**Q: We're planning overnight jobs with Claude's 300k extended output. How slow is it, and is there a surcharge for those giant responses?**

Allow generous time. With extended output, the Message Batches API beta enabled by the `output-300k-2026-03-24` header on supported models such as Claude Opus 5.5, one response of 300,000 tokens can take more than an hour to generate. Batches have a 24-hour processing window, so plan your submissions with that limit in mind.

As for cost, extended output is billed at standard batch pricing, with no special rate. That means the usual Message Batches discount applies, which is 50 percent off standard API prices.